The number looked absurd: a nonprofit's alert reported that 100% of its Claude spend was affected, even though most projects carry a program code. Its developer had filtered on the tag key `progam` with an empty entry, dropping a letter from `program`.

That typo explains the result. The Usage and Cost Analytics API's reports by project and project tag (beta, header `analytics-usage-cost-2026-08-24`) let an empty entry on a tag key that the organization hasn't created match all usage. When a project tag filter returns everything, check the tag key first, comparing it with the tag's name on the tags page in claude.ai (https://claude.ai/admin-settings/tags), and correct the filter.

An uncreated key behaves in opposite ways depending on the entry. With an empty entry it matches all usage, and with an actual value it matches nothing.